**Default labels on a custom `/model` entry in Claude Code**

A picker row described as `Custom model (<model-id>)` is showing the text that Claude Code falls back to when no description was provided for the entry added through `ANTHROPIC_CUSTOM_MODEL_OPTION`. The row's title has a fallback as well: a recognized ID displays the model's name, and an unrecognized one displays the ID itself. Neither label is required. To supply your own, set `ANTHROPIC_CUSTOM_MODEL_OPTION_DESCRIPTION` for the description and `ANTHROPIC_CUSTOM_MODEL_OPTION_NAME` for the title.